**Rejoining through the video service from a URL (Zoom Contact Center, iOS)**

For an iOS app to rejoin through the Zoom Contact Center video service, two things are configured first: the app's URL scheme and the admin rejoin URL. The remaining work runs from the `open url` callback to a pushed view controller. The contact-center skill of the Zoom plugin for Claude, in `anthropics/knowledge-work-plugins`, calls this sequence the rejoin flow.

```
1. Configure app URL scheme and admin rejoin URL
2. Forward open url callback to rejoin handler
3. Call video service rejoin API with prepared ZoomCCItem
4. Push returned view controller in completion block
```